Grouped by family, the Claude API's per-message effort beta looks as follows. Opus contributes the most, with three models: Claude Opus 5.6, Claude Opus 5.5 and Claude Opus 5. Fable has Claude Fable 5.2 and 5.1, Mythos has Claude Mythos 5.2 and 5.1, and Sonnet has Claude Sonnet 5.6 and 5.5. Haiku is represented by Claude Haiku 5.5 alone. On each of these, a Messages API conversation can move to a new effort level for later turns through an effort-only `system` message.